Sofia maintains an AI travel assistant. She wants to compare two prompts and two models, let the assistant call a booking function, and serve the experimental setup only to some of her users.

The AgentControl skills of the LaunchDarkly plugin for Claude match each of these tasks. With them, Claude creates and updates configs for a user's agents. It tries different models and prompts as variations, which are alternative versions within a config. It attaches tools for function calling, and it targets variations to the right users. For Sofia, that means one config for the travel assistant, variations for the model and prompt combinations she wants to try, an attached booking tool, and targeting that decides who receives which variation. She installs the plugin, signs in to LaunchDarkly when prompted, and asks Claude for each step. The plugin reaches LaunchDarkly through its hosted MCP server at mcp.launchdarkly.com.